**Q: What trade-offs come with putting web search into Claude's Message Batches API instead of making regular calls?**

The search price doesn't change, but completion time can. You can include the web search tool in Message Batches API requests, and its calls are priced the same as web search calls in regular Messages API requests.

The difference is throttling. To protect shared capacity, the Batches API throttles web search requests for each organization. A large batch with many searches, such as a fact-check run over a whole article archive, might therefore take longer to complete. Allow for that if something downstream waits on the batch. Your organization's web search rate limit appears on the Rate limits page in the Claude Console, and you can contact sales from that page to request a higher limit.